When users of a Claude-powered application might ask how much medicine to give a child, the developer can steer the answers through the system prompt. Anthropic supplies ready-made text for this purpose, and because that text is model-specific, the right move is to find the one for the model being called and paste it without rewording. An application on Claude Sonnet 4.6 therefore uses a different text than one on Claude Opus 5.5. These snippets are called medication dosing blocks, and each is wrapped in `<medical_guidance>` tags.